**`inferenceMaxTokensPerWindow` and `inferenceTokenWindowHours` in Code sessions**

`inferenceMaxTokensPerWindow` and `inferenceTokenWindowHours` are the Claude Desktop on 3P (third-party) configuration keys that set the token budget. The budget is shared across chats, tasks and Code sessions, so Code sessions do not get a separate allowance. Enforcement happens at two points: before each turn, and while a turn runs. Both keys are always applied and take effect on every Code session.